**Q: Sessions can make cloud calls as our self-hosted Agent Proxy's identity. Can I stop the risky ones?**

Yes, on a best-effort basis. Set the `SELF_HOSTED_AGENT_PROXY_BLOCK_DANGEROUS_CLOUD_CALLS` environment variable, which has no default, on Claude Code's self-hosted Agent Proxy. It takes `all`, or a comma-separated list of `secrets`, `credentials`, `compute`, `storage`, and `read-only`. Each value names a type of call that the proxy refuses when sessions make it as the proxy's cloud identity.

```bash
export SELF_HOSTED_AGENT_PROXY_BLOCK_DANGEROUS_CLOUD_CALLS=secrets,credentials,compute
```

Two cautions apply. The blocking is best-effort, so it isn't a guarantee that every such call is refused. Also, `storage` and `all` can reach beyond the proxy's identity: they can refuse S3 and Cloud Storage copies made with other credentials too.